# Platform comparison: a request that mixes product manuals and photos

Consider a repair assistant that sends Claude 18 equipment photos plus four PDF manuals in one request. Whether that works unchanged depends on where the model is called.

| Question | Claude API (first-party) | Claude Models on Google Cloud (Google managed) | Amazon Bedrock |
| --- | --- | --- | --- |
| Largest image, base64-encoded | 10 MB | 10 MB | 5 MB |
| Do PDFs count toward the 20-image threshold? | Only `image` blocks count | Yes | Yes |
| Request size limit | 128 MB | The platform's own, lower | The platform's own, lower |
| Image sources | base64, URL, `file_id` | base64 only | base64 only |

The threshold row decides this case. Images are normally allowed up to 8000x8000 px, and a stricter per-image dimension limit takes over above 20. On Amazon Bedrock and the Google-managed platform, document blocks are added to image blocks, so 18 photos and four PDFs total 22 and trigger it. A third limit, the model's native resolution, is separate: photos above it are normally downscaled.

How many images can the request grow to? The ceiling follows the model's context window. Models with a 200k-token window accept 100 images per API request, and every other model accepts 600. The claude.ai app is different again, at 20 images per message and 10 MB each.

Payload size may stop the request before the count does. Where `file_id` sources are available, uploading photos through the Files API and referencing them keeps the body small. That is not a guarantee of reaching 600: many large images can still fail earlier, so cut dimensions or file sizes before uploading, for example by downsampling.